A support technician for an online music school gets three complaints in one afternoon. One teacher shows up as a black rectangle, another cannot get her picture to start at all, and a third looks blurry.

The school's app uses the Zoom Video SDK, and the Zoom plugin for Claude, a partner-built plugin in the anthropics/knowledge-work-plugins repository, handles each symptom separately in its troubleshooting reference for video problems. A black screen may mean permission was denied, so the app should request camera permission. Video that does not start may mean the camera is already in use, and the fix is to close other apps using the camera. Poor quality may come from limited bandwidth, so the step is to check the network connection. The technician matches each teacher to one of these possible causes and works through the listed solution.